# Checklist: Controls and Feedback for a Litigation Team Adopting Claude

Anthropic's guide "Claude for the legal industry" observes that litigation practices process huge volumes of unstructured material on tight timelines. It says Claude can shorten their review cycles and improve consistency. The checklist below pairs those uses with the safeguards that the guide's adoption roadmap recommends for legal organizations in general.

**Uses the guide lists for litigation and disputes**

- Discovery document review and privilege coding
- Deposition preparation and witness summaries
- Brief drafting and citation checking
- Pleadings analysis and motion drafting
- Expert report review

**Before the pilot, in the foundation phase**

- The enterprise controls are configured: SSO (single sign-on), SCIM (user provisioning), audit logs and custom data retention. The roadmap says this needs to happen at the foundation stage.
- Governance is being scoped in parallel with access setup. The roadmap names three workstreams that should run alongside it: legal hold, privilege protection and data-privacy review.

**During the pilot**

- A check-in with each pilot team is scheduled every week. The roadmap's reason is that these meetings surface edge cases fast, and the organization wants to hear about them while they are fresh.
- The check-ins give lawyers a chance to report the kinds of edge case the roadmap mentions: citation hallucination, meaning a citation that Claude has made up, and jurisdiction-specific variations.